Subagents and model calls inside tools count as request paths of their own when handling Claude classifier refusals, the responses a safety check ends with `stop_reason: "refusal"`. Fallback, which resends a refused request to another model, has to be arranged for each of them. An app whose main call has fallback still needs it added to every subagent and to every tool whose code calls Claude.